`response.content` in the Anthropic Python SDK holds the content blocks of a Claude Messages API response, and each block has a `type`. Passing a filtered generator to `next` picks out the first block whose type is `"text"` and returns its `text`. The second argument, `""`, is the default, so a response with no text block produces an empty string.

```python
text = next((block.text for block in response.content if block.type == "text"), "")
```